**Q: How do I start Claude Code without any CLAUDE.md files loaded?**

Launch it with the environment variable `CLAUDE_CODE_DISABLE_CLAUDE_MDS` set to `1`:

```bash
export CLAUDE_CODE_DISABLE_CLAUDE_MDS=1
claude
```

CLAUDE.md files are the memory files that Claude Code loads into Claude's context. With this variable set, none of them load. The effect is wider than the project's own file: user memory files and auto memory files are kept out of context too, so don't expect your personal CLAUDE.md to still apply. A variable exported in your shell lasts for that terminal session. To apply it every time `claude` runs, put it under the `env` key of a `settings.json` file instead.